Retiring the web app did not mean that Anthropic dropped what people created there. Anthropic retains those conversations, projects, and files so that users at an agency moving to Claude Desktop can bring their work over. The tool for doing so is the Claude for Government Web import, which each user runs personally. An agency that needs to know how long the data is kept asks its Anthropic representative.